When a software vendor asks a company to apply for safeguards access, the company should follow the process for applying from a vendor's link and skip the standard application. Whichever path applies, Anthropic's approval is the gate. No company can switch on the beta Enterprise Frontier Safeguards (EFS) program until Anthropic has approved it.